The Claude Code extension for VS Code covers five main areas. You can chat with Claude, pointing it at files, switching models, and working with its responses. You can control edits by approving each one, reviewing a plan first, or undoing changes. Sessions can run side by side, and past conversations can be resumed. Other tools connect through MCP servers and plugins, or you can let Claude use Chrome. Finally, you can switch accounts, use a provider, and see your usage.